An administrator gets a ticket from a developer: a Claude Code conversation was left in plan mode, but reopening it with `claude --continue` lands in a different permission mode, and so does switching to it with `/resume`. The developer passed no unusual flags.

When plan mode doesn't return after a resume from the command line or with `/resume`, two configuration causes are worth checking. One is a deny rule that removes the `ExitPlanMode` tool. The other is the `permissions.denyInsteadOfPrompting` setting being on. On a terminal resume such as `claude --continue`, either one makes Claude Code start the session in the permission mode a new session would start in. The administrator should review the deny rules and settings that apply to this developer for those two names, in addition to the rules of the resume route used.